**Gateway header configured, MCP sign-in still blocked**

*I added our proxy's required header to my OAuth MCP server in Claude Code, and the browser shows a gateway error instead of the login page. Isn't the header sent everywhere?*

No. In v2.1.299 or later, Claude Code attaches your configured headers, minus `Authorization`, to the sign-in, token refresh, and token revocation requests going to the server's origin, meaning the scheme, host, and port in its `url`.

Two places fall outside that. The authorization page loads in your browser, which doesn't send those headers; that matches your symptom. Sign-in also fails when the authorization server is on a different origin and its gateway requires the header too. In either case, ask whoever runs the gateway to let the page or the OAuth requests through without the header.